When a Claude Enterprise custom role should treat the tools of one connected service differently, for example allowing some Jira tools and hiding others, set that connector to Custom and configure the tools one by one. Whether the target is a single tool, a whole connector, or all connectors, the choices are "Blocked," "Always ask," and "Always allow." These options are on the role editor's Connectors tab.